**Q: What are all the possible results after Anthropic rules on an EFS application from a vendor's link? I want to brief my team.**

The Verification Portal page for an Enterprise Frontier Safeguards (EFS, in beta) application shows one of four states:

- **Approved** with **Finish setup**: proceed to setup.
- **You're approved** with **Set up organizations**: the EFS terms aren't open to your company. The data retention exemption is still available where Legacy zero data retention (Legacy ZDR) applies. For EFS, click **Contact support**.
- **Setup isn't open for this organization yet**: you're approved, but this organization can't accept the terms. Click **Contact support**.
- **Not eligible yet**: Anthropic didn't approve the application, or the approval ended. Click **Apply again** once the stated time arrives, or **Contact support** if none is given.